**A Zoom RTMS connection that dies after about a minute**

About 60 seconds on the signaling connection and about 65 seconds on the media connection are the timeouts that apply when a Zoom RTMS client leaves heartbeats unanswered. A connection that shuts unexpectedly after roughly 60 seconds therefore signals a missing reply. The required reply copies the incoming timestamp:

```javascript
ws.send(JSON.stringify({ msg_type: 13, timestamp: msg.timestamp }));
```

It is sent whenever the parsed incoming message `msg` has `msg_type` 12, the heartbeat, as the RTMS skill of the partner-built Zoom Plugin for Claude explains.